Tools that need approval are a poor fit for scheduled deployments, which run an agent at set times on a self-hosted Claude Managed Agents server. A run can stop to wait for a person, and a wait for approval can hold a worker for an hour. Give the scheduled agent tools that need no approval, and write in the run's first message that nobody is there to answer questions.